Easier regeneration is the reason a drafted clinical trial protocol keeps its separate parts even after they are joined into `02_protocol_draft.md` in Step 4. The parts are `02_protocol_foundation.md` (sections 1-6, from Step 2), `03_protocol_intervention.md` (sections 7-8, from Step 3) and `04_protocol_operations.md` (sections 9-12, also from Step 4). People can read all four and change them by hand. In the clinical-trial-protocol-skill of the anthropics/life-sciences repository they are known as markdown waypoints.